Anthropic's official SDKs for calling Claude on Google Cloud's Vertex AI are provided for four languages: Python, TypeScript, Go, and Ruby. The SDK runs on the developer's server, sends the request to Vertex AI, and receives the response that contains Claude's generated text. It belongs on the server and not in client-side code, since the requests need secret credentials.